# Architecture decision record: a federated admin identity for organization webhooks

**Context.** A pipeline will manage organization webhooks with the Anthropic Terraform provider on the Claude API. The candidate credential is a federation token whose only OAuth scope is `org:admin`.

**Forces.** The provider classes that token as organization-level, so its provider block isn't allowed to set `workspace_id`. The token is nevertheless tied to a workspace, and organization webhooks can be managed only when that workspace is the organization's default workspace. No provider argument can pin it.

A login limited to `org:admin` looks similar but differs on this point: it isn't tied to any workspace. It shares the organization-level label, and the ban on `workspace_id`, with Admin API keys. A login with any other set of scopes acts in the workspace picked at sign-in, falling back to the default workspace.

**How a federation token gets its workspace.** It comes from the federation rule. A rule with a single workspace supplies that workspace. For a rule that covers several workspaces or all of them, the profile file's own `workspace_id` setting decides, and the provider block's argument plays no part. A federation profile whose scope isn't solely `org:admin` acts in the workspace found this way.

**Decision.** Tie the token to the default workspace on the credential side, and keep the block minimal:

```hcl
provider "anthropic" {
  organization_id = "00000000-0000-0000-0000-000000000000"
}
```

**Consequences.** Reviewers must read two sets of settings. The provider's `organization_id` and `workspace_id` arguments come only from the block. Profile settings with those names, and the `ANTHROPIC_ORGANIZATION_ID` and `ANTHROPIC_WORKSPACE_ID` federation environment variables, are part of the credential. A profile's `workspace_id` is the workspace it signs in to.